`contact:read` and `contact:read:admin` are the two scopes under the Contacts heading of Zoom's classic OAuth scopes, as listed in the partner-built Zoom plugin for Claude (anthropics/knowledge-work-plugins on GitHub). The first is described as "View current user's contacts" and the second as "View all users' contacts". They differ in whose contacts they cover, while each is associated with the same single API, Search company contacts.